Claude Duet, Anthropic's app with Claude as a proactive agent, can be used in two ways: on claude.ai, or as a standalone app on iOS and Android. The Claude changelog gave these options on October 21, 2026, when it announced the research preview. Access to that preview is by waitlist, starting in the US.